**Q: Checking before I start: the Zoom plugin's AI Integration guide lets me bring my own custom AI service instead of OpenAI, correct?**

Correct. The AI Integration guide in the Zoom plugin (partner-built folder of Anthropic's knowledge-work-plugins repository) lists an AI/ML service as a prerequisite and gives OpenAI, Azure or a custom service as the examples.

That is one of three prerequisites. You also need a way to reach the meeting's media, which means either access to RTMS, used for real-time media access, or the Meeting SDK for Linux. The third requirement is real-time processing infrastructure. The guide states the media requirement as an either/or, "RTMS access or Meeting SDK (Linux)", so one of the two satisfies it.